Reusing an existing PreToolUse blocking script for the shell commands that run while a skill loads in Claude Code takes no change to its JSON output. The load-time event, available from v2.1.332, accepts the PreToolUse response format, and a shared script keeps `hookEventName` set to `PreToolUse`. Only a script dedicated to load-time commands has the option of naming the event itself, `PreSkillShellCommand`:

```json
{
  "hookSpecificOutput": {
    "hookEventName": "PreSkillShellCommand",
    "permissionDecision": "deny",
    "permissionDecisionReason": "Command not allowed while a skill loads"
  }
}
```